**If `plugin.json` has no `displayName` or `description`, does the server fill them in from somewhere?**

It can. With the Plugins API for Claude Enterprise, this happens when the upload has a top-level `SKILL.md` whose frontmatter declares plugin components under a manifest key such as `commands` or `mcpServers`. The server merges that file into the plugin manifest, and two values get trimmed on the way:

- The frontmatter's `name` becomes the manifest's `displayName`, keeping only its first 64 characters.
- A `description` taken from that `SKILL.md` keeps only its first 500 characters.

To control the exact wording, set both fields in `.claude-plugin/plugin.json`, which takes precedence. There, the upload rules allow at most 64 characters for `displayName` and 500 for `description`.